Three requests sit on Dele's list as he configures Claude Code for a game studio: tidy code automatically after edits, have several reviewers look at changes at once, and let Claude reach the team's database. He is unsure which kind of extension handles which.

The `claude-automation-recommender` skill, in the claude-code-setup plugin of Anthropic's anthropics/claude-plugins-official repository, says what each type is best for. Hooks are automatic actions on tool events, such as format on save, lint and block edits, so formatting is a hook. Subagents are specialized reviewers or analyzers that run in parallel, which covers the reviews. MCP servers are external tool integrations for databases, APIs, browsers and docs, which covers the database. The remaining two types are skills, meaning packaged expertise, workflows and repeatable tasks invoked by Claude or by the user via `/skill-name`, and plugins, which are installable collections of skills.